Where should the code be exchanged once a desktop or mobile app has checked the callback? With a confidential client, pass the code, the code verifier, the `nonce` and the redirect URI to your server, let it exchange the code, validate the ID token and create or link the account, and have it deliver the session inside the response body instead of a cookie. With a public client, the app performs that work itself. Client type is what settles Steps 3 to 5 in an on-device Sign in with Claude (beta) flow.